Claude on Claude.ai can write several distinct strategic variations of one piece of content, ranging from consensus-building to thought-provoking. Having them together lets a user test different approaches and choose the version that fits their goals. For a Twitter thread, an example follow-up prompt is: "This thread needs to be more thought-provoking. Give me three versions: safe, debatable, and contrarian."